What's the shortest time you can keep risk detection reviews and past checks on a self-hosted Claude Managed Agents server? The floor is `672h`. Ask for less on a server that offers risk detection (session review for risky acts) with `risk_detection.serve` left unset, and the server substitutes `672h` and goes on deleting data. Ask for less after writing `serve: true` yourself, and startup fails. The key this minimum applies to is `risk_detection.retention_age`.